**Getting a 404 "model not found" from Claude Code on Vertex. What do I check?**

Two things, in order. First, confirm that the model is enabled in Model Garden, the area of the Google Cloud console that holds a card for each model. Second, verify that the model is available in the location you gave Claude Code. If your region is `global`, look under "Supported features" in Model Garden and make sure the models you use support global endpoints. These steps apply to Claude Code on Google Cloud's Agent Platform (Google managed), which Claude Code labels Google Vertex AI. Running `/status` shows the region and resolved model you're currently using.